Claude can go off in a Slack channel right after a Terraform apply even though nobody wrote `false` for that channel. This happens with Claude Tag (beta, Claude Enterprise organizations only) when three conditions meet: the channel stored `true`, the value that it would inherit is `false`, and the resource's `settings` omitted the on/off setting. The apply clears the stored `true`, and the inherited `false` takes effect. Workspace resources follow the same rule. The setting to look for in the configuration is `enabled`.